The MSCI connector is an MCP connector for Claude that gives users access to MSCI's proprietary index data. With it, Anthropic says, users can quickly gain insights into index performance, exposures, constituents and methodologies. Anthropic announced it together with the FactSet connector as one of two new connectors that give Claude direct access to institutional data platforms.